The `/legal-hold` skill in Anthropic's `litigation-legal` plugin says to keep this header off an outgoing hold notice:

```
PRIVILEGED & CONFIDENTIAL — ATTORNEY WORK PRODUCT — PREPARED AT THE DIRECTION OF COUNSEL
```

The notice is an external deliverable sent to custodians, the people asked to preserve material, so it carries the template's attorney-client marking instead. The skill adds that the correct marking should be confirmed for the jurisdiction and the matter.